`Not found` is the bare message of a 404 `not_found_error` that the Claude Compliance API sends when a request carries no credential it accepts. Two situations produce it: the request has no API key at all, or its key is of the wrong type. The accepted types are a Compliance Access Key (`sk-ant-api01-...`) and a Console Admin API key (`sk-ant-admin01-...`). A Developer API key, which begins with `sk-ant-api03-`, is not accepted. The organization settings and Security posture endpoints differ, answering such requests with 401.

```text
Not found
```